**One helper function for all advisor swaps?**

*I'm scripting advisor model changes across many Claude Managed Agents agents. Can the script always send a minimal `multiagent` payload?*

No, it has to branch on the type of each retrieved agent's `multiagent` block. In Claude Managed Agents (beta), the advisor is the second model an agent consults, and the two block types treat omitted settings differently:

- **`multiagent_20261001`:** send only the block's `type` and its `advisor` setting. The agent keeps the block's other settings.
- **`coordinator`:** send the whole block as retrieved, with the advisor's new model in it. Every setting you leave out takes its default.

A minimal payload sent to a `coordinator` agent would therefore reset its other settings. The new advisor model must also form a valid pair with the agent's model, or the update returns a 400 error.